Omar owns a bike repair shop and uploads his logo while asking for a Slack GIF. Should the animation contain that exact picture, or only borrow its look? Anthropic's slack-gif-creator skill, which gives Claude guidance for making Slack GIFs, leaves the answer to the wording of the request.

Although it includes no pre-built graphics, the skill tells Claude to load an uploaded image with PIL, the Python imaging library, and work with it:

```python
from PIL import Image

uploaded = Image.open('file.png')
```

Claude is then told to interpret whether the user wants the image used directly or just as inspiration. Requests such as "animate this" or "split this into frames" point to direct use. A phrase like "make something like this" points to inspiration, where the upload serves as a reference for colors or style. Omar's choice of words decides which applies.